Progress bars in a genealogy-research app sometimes spin forever. It happens after a customer removes a search while the agent still has background work going. Other removals fail outright with a 400 error, although the agent appeared to be waiting.

The cause is deleting a Claude Managed Agents (beta) session that has a workflow run open. A session can be `idle` (waiting for input) with a run still open, and deleting it then might return a 400 error or might succeed. After a delete that succeeds, no `workflow_run` event reports the end of the session's runs, so an interface waiting for that event never gets it.

Before deleting, send a `user.message` asking the agent to stop its runs, or wait until each run has ended. Then delete once the session is `idle`. Deletion is permanent. In Python:

```python
client.beta.sessions.delete(session.id)
```